**Test connection** is the check an administrator runs on an Inference hooks endpoint in a Claude Enterprise organization, and its result reports the verdict that the AI security server (your verdict-returning service) sent back. Before running it, expose the server at a public `https://` URL, for instance behind a TLS-terminating reverse proxy on a host you control. The administrator then sets that URL as the endpoint and starts the test. An allow-everything server shows an allow verdict.